# SDL2's place in a GTK app for the Zoom Video SDK

A GTK app on the Zoom Video SDK for Linux needs a way to put video frames on screen. "SDK Wrappers and GUI Integration", a guide in the partner-built Zoom plugin in Anthropic's knowledge-work-plugins repository, lists SDL2 / Cairo as the rendering tools for GTK, in contrast to QPainter / QImage for Qt. Its GTK sample uses SDL2, which takes YUV data directly and handles the conversion. The sample's `renderFrame` method updates a texture with `SDL_UpdateYUVTexture` and then draws it:

```cpp
SDL_RenderClear(m_renderer);
SDL_RenderCopy(m_renderer, m_texture, nullptr, nullptr);
SDL_RenderPresent(m_renderer);
```

This choice shows up in the list of system packages. For Ubuntu and Debian the guide installs six with `sudo apt install`: `build-essential`, `cmake`, `libgtkmm-3.0-dev`, `libsdl2-dev`, `libasound2-dev` and `libcurl4-openssl-dev`. SDL2's package shares an install command with the GTKmm one.

It shows up again at link time, where the SDL2 libraries are the second of four entries for the sample executable, `SkeletonDemo`:

```cmake
target_link_libraries(SkeletonDemo
    ${GTKMM_LIBRARIES}
    ${SDL2_LIBRARIES}
    ${ALSA_LIBRARIES}
    ${CMAKE_SOURCE_DIR}/lib/libvideosdk.so
)
```

The first entry supplies GTKmm, the C++ wrapper for GTK, and the third supplies ALSA, the audio library. The fourth is the native Zoom Video SDK, referenced by its path in the `lib` folder of the CMake source directory.